**We've been writing Ruby setup scripts to define our Claude Managed Agents agents and environments. Before we standardize on that across teams, is there an approach Anthropic actually recommends?**

Yes. The recommendation is to define agents and environments as files, keep those files under version control, and sync them to the platform with the `ant apply` command of the `ant` CLI. Your Ruby application then holds on to the agent ID and uses it to start sessions with `client.beta.sessions.create`.

Creating them in code is still available through `client.beta.agents.create` and `client.beta.environments.create` in the Anthropic Ruby SDK. Those calls are meant for cases where you must provision programmatically. If one of your teams is in that position, keep the create call in setup and out of the request path, because agents are persistent and are meant to be created once.